Identical input succeeded yesterday and fails today in a brewery's tasting-note generator, and the developer has spent an hour hunting for a typo in the JSON sent to the Claude API. The status is 400 `invalid_request_error`.

That status has two kinds of cause. One is a problem with the format or content of the request. The other is spending: the Claude API answers 400 when usage reaches a spend limit that you set on your organization or workspace. Limits on the Claude Code workspace are the exception, since they can produce a 429 instead.

The `message` value in the response's `error` object is the thing to read first. If it names a problem with the request, the developer fixes that part of the payload. If it doesn't, the next step is to compare usage with the organization's and workspace's spend limits.